A technical writer, Priyanka, is preparing onboarding notes for colleagues who build on the Model Context Protocol (MCP). She needs one short sample showing how the contents of an ordinary `.txt` file look as JSON.

The matching type in MCP schema version 2026-07-28 is `TextResourceContents`, which carries the text of a resource. A text file looks like this:

```json
{
  "uri": "file:///example.txt",
  "mimeType": "text/plain",
  "text": "Resource content"
}
```

In the sample, `uri` identifies the resource, `mimeType` states its MIME type, and `text` holds the item's text. Priyanka's notes can mark `uri` and `text` as required and `mimeType` as optional, to be given if known. They should also warn that `text` must only be set when the item can really be represented as text, not binary data.